Once a contract review is finished, Arjun usually copies it out of Claude into an email to the sales lead who owns the deal. Questions come back in replies, and soon there are three versions in circulation.

Claude Docs lets him share the review and edit it with his team directly in Claude. He asks Claude to write the review as a doc, checks it, then clicks **Share** and gives the deal owner edit access. Until he shares it, nobody else can open the doc.

To ask Arjun something, the deal owner selects text, clicks **Comment**, unchecks **Send to Claude**, and posts the question. When the review needs changing, Arjun replies in that thread with **Send to Claude** checked and describes the change, and Claude can then edit the doc.